**Telling model-made tool calls from server-tool calls in the Claude Messages API**

A tool invocation can come straight from the model or be generated by a server-side tool. The first case is `DirectCaller`, with type `direct`. The second is `ServerToolCaller`, with type `code_execution_20250825` and a `tool_id` that begins with `srvtoolu_` followed by letters, digits or underscores. There is also `ServerToolCaller20260120`, with type `code_execution_20260120` and its own `tool_id`. Any of the three can appear in the optional `caller` field of a `tool_use` block.

```json
"caller": {"type": "direct"}
```

```json
"caller": {"type": "code_execution_20260120", "tool_id": "<tool ID>"}
```